A pod or host running the tunnel stack for an MCP tunnel in Claude Enterprise may connect successfully and still be turned away when it reconnects later. This can happen once more than 4 such pods or hosts are on the tunnel. Since a change can bring up one more, keep the total over every cluster and host to three or fewer, which leaves room under the maximum of 4 simultaneous tunnel clients.